The product handbook at Priya's company is finished, and as its editor she would like Claude to keep reading that repository without changing it. Her request to the beta Claude Tag API adds the repository to `read_only_repositories`, and it is refused with HTTP 400 and the error code `repository_writable`.

Repository access in Claude Tag is granted by a Bundle, and this Bundle grants write access to the handbook. The API returns `repository_writable` when an added entry of `read_only_repositories` names a repository that the Bundle grants write access to, and the request leaves `repositories` out. The `BetaRepositoryWritableErrorDetails` object lists every such entry, unchanged and in the order she sent them:

```json
{
  "error_code": "repository_writable",
  "repositories": ["<entry as sent>"]
}
```

Since the missing `repositories` field is part of what triggers the refusal, Priya's next attempt sends that field together with `read_only_repositories`.